**The `isError` field**

`isError` is a field included in each result from an MCP (Model Context Protocol) tool, and it is true when the tool failed. A failed result needs two things. One is `isError` set to true, because without it the error message looks like a successful answer. The other is the error message itself, because without that text Claude has to guess what went wrong.